At a biotech startup, Arjun wants Claude to use a dedicated account for one Google service and its own identity for another. He assumes that means building a second trust setup in Google Cloud.

Claude Tag lets him reuse the first. The same workload identity provider can be connected more than once, for example once with a service account and once without. He opens **Connect a Google Cloud identity** twice, enters the same value in **Workload identity provider**, and fills **Service account to act as (optional)** only the first time.

One rule applies: no two Google Cloud connections in one bundle may share a host under **Allowed hosts**. A bundle is the group a connection is created in, and each connection applies wherever its bundle applies. If both connections go in one bundle, only one of them can list `storage.googleapis.com`.